An application that sends its Claude requests through Converse on Amazon Bedrock (bedrock-runtime) cannot use that path to insert a system instruction partway through a conversation. The path that supports it on bedrock-runtime is InvokeModel, carrying a Messages API request whose `messages` array holds a `{"role": "system"}` entry. The feature in question is called mid-conversation system messages. It lets an operator add instructions late in a session while leaving the top-level `system` field, and therefore the cached prompt prefix, unchanged.